**The `Cross-matter context:` flag, set to `on`**

`Cross-matter context:` is a flag in the practice-level CLAUDE.md of Anthropic's claude-for-legal product-legal plugin. The matter-workspace skill says that with the flag `on`, a skill may read files across matter folders (each holding one client engagement) only when the user explicitly asks. Its example request is "compare our position on liability caps across the last five vendor matters". Turning the flag on does not change the default, which is to load only the active matter unless the user asks for a cross-matter view.